`ant auth print-credentials --access-token` lets cURL use a sign-in made with the `ant` CLI. After running `ant auth login`, embed the command in an `Authorization` header as a bearer token, and add that header to each Claude API request you send with cURL:

```bash
-H "Authorization: Bearer $(ant auth print-credentials --access-token)"
```